A survey startup's build pipeline has a step that nobody has touched in months: it sends a finished prompt to Anthropic and gets back a reusable template. In late July 2026, an engineer auditing external dependencies asked whether the step was safe to keep.

It had a removal date. The step called one of the experimental prompt tools APIs, and on July 17, 2026, Anthropic announced that all three would be retired on August 17, 2026:

```
/v1/experimental/generate_prompt
/v1/experimental/improve_prompt
/v1/experimental/templatize_prompt
```

They generated, improved and templatized prompts, respectively. After removal, requests to these endpoints return an error, so the engineer had to search the pipeline for those paths and take the calls out before the deadline. The legacy Workbench in the Claude Console (platform.claude.com/workbench) shared that schedule, with access ending on August 17, 2026.